A product manager is choosing between a recent Claude model and an older one for a writing tool, and she wonders whether both label their output in a way that software can detect. The date to know is August 2, 2026. Claude models launched on or after that day support machine-readable marking at launch, meaning watermarks embedded in generated text and Content Credentials (C2PA) on generated files where supported. For AI systems launched before August 2, 2026, the EU AI Act includes a transition period, and Anthropic is adding watermarks to outputs from Claude models released before that date. She should therefore check an earlier model by name. Content that a model generated before marking was supported for it may carry no detectable mark.